`write:members` and `write:rbac_groups` work as a pair on an Enterprise Admin API key for two Admin API user management tasks. The first is assigning the `managed` role, whether through a role change or through an invite. The second is assigning groups on an invite. `write:members` is the scope for role changes and invites, and `write:rbac_groups` is the scope for managing groups and their members; these two tasks call for both.